Fragua Data Spain is a plugin in the Claude marketplace on claude.com. It provides Spanish real estate insights from Fragua by Atlas Real Estate Analytics, and its listing offers an "Add to Claude" option. The plugin bundles a connector of the same name with two skills, one called fragua-data-spain-governance and one called get-started.